**Q: With Schwab connected as custodian, can `/pre-meeting` get performance and drift numbers from it?**

Not from the custodian. The `/pre-meeting` skill in Claude for Financial Advisors describes the custodian, with Schwab as its example, as the party that holds the accounts and serves as the legal record of what is in them. According to the skill, it computes nothing on top of that: no performance vs. benchmark, no target allocation and no drift. The skill pulls performance vs. benchmark and allocation vs. target and drift from the portfolio platform instead, for example Orion Connect, Addepar or Envestnet/Tamarac.